A data engineer at a retail chain has been copying adoption figures off a screen into the company warehouse by hand. The people-analytics team now wants a row per employee per day showing how much work each person delegated to Claude.

The Analytics API, available on the Enterprise plan only, gives programmatic access to Claude Cowork usage data aggregated per day. Its per-user daily Cowork metrics are:

- distinct sessions started
- tool actions completed
- dispatch turns (autonomous background work, exclusive to Claude Cowork)
- messages sent
- skill invocations, total and distinct
- connector invocations, total and distinct

The engineer schedules a pull from the Analytics API and maps these metrics to warehouse columns. Where members have the unified Claude experience, their chat and Cowork usage is reported under `Chat and Cowork unified`, so the job includes that category whenever it totals Cowork messages, tokens, or spend.